**Always-on agent compaction: which clouds have it?**

*Mapping out where we could host long-running Managed Agents sessions with automatic history summaries. I assumed anything on AWS counts.*

The AWS options differ. Managed Agents compaction, which is in beta and always on, is listed on three platforms:

- Claude API
- Claude Platform on AWS
- Claude Models on Google Cloud (Anthropic managed)

Amazon Bedrock and Amazon Bedrock (bedrock-runtime) list threshold compaction for the Messages API only. On those two, also in beta, you opt in with a `compact_20260112` edit in `context_management.edits`, and the API summarizes older context when input tokens reach the trigger. Among the AWS routes, Claude Platform on AWS is the one that lists compaction for Managed Agents.